Descript is a video editing product that treats a video like a document. A user changes the text, and Descript updates the video to match that change. The product includes an AI agent called Underlord, which is powered by Claude. Underlord's job is to automate complex edits that Descript users would otherwise carry out manually.